**Git for Windows and Claude Code**

Git for Windows is an optional install for people who run Claude Code on native Windows. It supplies Git Bash, which two Claude Code tools depend on: the Bash tool and the Monitor tool. Its presence also decides how shell commands run. When Git for Windows is installed, Claude Code uses Git Bash for the Bash tool. When it is absent, Claude Code runs shell commands through the PowerShell tool.